**Q: Our Cowork dashboard groups by `user.email`, but on our third-party deployment that field is never there. What identifies the user?**

Switch the grouping to `enduser.id`. On third-party Cowork deployments, `user.email` is absent from OpenTelemetry events, and the export identifies users with the `enduser.id` resource attribute, which holds the signed-in user's identity. The `endUserAttribution` setting controls it, so check that setting when you configure user attribution.

The attribute exists on third-party deployments only. First-party deployments work the other way: their events include `user.email` in the event attributes and don't carry `enduser.id`. A dashboard built for one deployment type needs a different user field for the other. Cowork monitoring is available on Team and Enterprise plans.